`anthropic::types::beta::messages` is the module of types for beta Messages features in the Claude API's Rust SDK (itself in beta). These are the types that `client.beta().messages()` accepts. Most names start with `Beta`, as `BetaMessageParam` does. `MessageCreateParams` is an exception with no prefix, so for a beta call it must be imported from this module and not from `anthropic::types::messages`.

```rust
use anthropic::types::beta::messages::{BetaMessageParam, MessageCreateParams};

let params = MessageCreateParams::new("claude-opus-5-6", [BetaMessageParam::user("Hello")], 16000);
let message = client.beta().messages().create(params).await?;
```